Assuming that the SDK will quietly try again after a mid-stream failure is a mistake when streaming from the Claude API in Rust. The Rust SDK stops short of that: a stream that has started is not retried. If the response fails after several events, the application gets the error and decides what happens next. This applies to streams opened with `client.messages().create_stream(params)`, where an API error in the middle is reported as `anthropic::StreamError::Event`.